A beekeeping advice app on Claude Opus 5.6 regenerates the whole request from its database on every turn, so small differences creep in and multi-turn chats start failing. Claude Opus 5.6 has preserved thinking: when thinking blocks are sent back, the Claude API runs a prefix check on whether `system`, `tools`, or an earlier message changed after each block was written. The cure is an append-only integration, built on three habits:

1. Return every assistant turn exactly as the API produced it, keeping thinking blocks whose text is empty.
2. Create `system` and `tools` once when the conversation starts, and resend that same copy with every request.
3. Add each update, such as a new hive inspection result, as a new message at the end, and never move or remove it later.

Code that keeps these habits doesn't cause prefix check failures.